**List API Keys (Claude API, beta)**

List API Keys is one of the beta organization endpoints of the Claude API. It is a `GET` request to the path `/v1/organizations/api_keys`, so the full URL is `https://api.anthropic.com/v1/organizations/api_keys`. The call returns the API keys of the organization as a paginated list, meaning the keys come back one page at a time instead of all in one response.

```bash
curl https://api.anthropic.com/v1/organizations/api_keys \
    -H 'anthropic-version: 2026-10-21' \
    -H "Authorization: Bearer $ANTHROPIC_API_KEY"
```